**Timeline: one Zoom Video SDK session through the webhook tracker**

The minutes-calculation guide in the Zoom plugin (anthropics/knowledge-work-plugins) includes a real-time tracker built on Express. It counts participant-minutes, the sum of each participant's time in a session. Zoom events arrive at a `POST /webhook` handler, which switches on the event name and answers with HTTP 200. State lives in two in-memory structures:

```javascript
// In-memory storage (use database in production)
const activeSessions = new Map();
const usageRecords = [];
```

**1. `session.started`.** The session enters `activeSessions` under its session id, with its name, start time and an empty participants Map.

**2. `session.participant_joined`.** The person is added to that session's participants Map, keyed by `participant_id`, with a join time and a leave time of `null`.

**3. `session.participant_left`.** The matching entry receives its leave time.

**4. `session.ended`.** Anyone still lacking a leave time is treated as having left at the session's `end_time`. The handler totals the minutes, pushes a record onto `usageRecords` and deletes the session from `activeSessions`.

**5. Later, a usage query.** A request to `GET /usage/current-month` keeps only the records whose sessions started on or after the first day of the current month. Its JSON response holds `period`, `totalSessions`, `totalParticipantMinutes` and `records`.

As the code comment warns, a production deployment should replace the in-memory storage with a database.